The volunteer coordinator at a river conservation group accepts that some of his recurring tasks should stop living in one-off conversations with Claude. His trouble is choosing where to begin, since he uses it for several different jobs and has time to change only one.

Anthropic's webinar "Claude for Nonprofits: Moving Your Workflow Beyond Chat" ends its hands-on portion with an exercise for this decision. Attendees open their own Claude and paste in a copy-paste prompt that the webinar provides. The prompt looks at the attendee's own Claude usage and tells them which workflow to move past chat first. In the webinar's terms, moving past chat means adding a Project, a Skill or a Connector. Because the prompt works from his usage rather than from the session's grant writing and donor data demonstrations, the coordinator's answer concerns his own workflows. The webinar is available on demand.